**Which term applies to your fallback setup?**

Both built-in ways of falling back after a Claude refusal need something that keeps later turns on the model that gave the answer. To find the right name for it, start from how the application falls back. If the retry happens through server-side fallback, the mechanism to look up is sticky routing. If the application uses client-side fallback, it is the fallback state. The purpose doesn't vary between them on Claude Platform; only the kind of fallback does.